Whether a company should enter a new country at all is a question that one of Anthropic's legal skills deliberately leaves alone. It takes the expansion as settled and works on planning the international hiring that follows. This is the scope of the `international-expansion` skill, found in the employment-legal plugin (the Employment Counsel Plugin) of the claude-for-legal GitHub repository.